# Checklist: preparing to connect an AWS role to Claude Tag

Work through these items before creating anything in AWS for a Claude Tag role connection, which lets Claude sign in to an IAM role with an identity token.

**1. Confirm your Claude permissions.** Only an organization Owner, or an admin with full Claude Tag management permission, can connect a role. The work happens in the **Cloud roles** section of the **Federated agent access** page (`claude.ai/admin-settings/claude-tag/federated-cloud-access`), found under **Claude Tag** in the admin settings sidebar.

**2. Confirm AWS access and partition.** An IAM identity provider and an IAM role have to be created in an account in the standard AWS partition. Roles in AWS GovCloud (US) and AWS China can't be connected. When another person manages the AWS account, pass them the console values and the trust policy.

**3. List the service hosts.** Write down which AWS hosts Claude will call. For S3 in a single region, that list could be `s3.us-west-2.amazonaws.com` and `*.s3.us-west-2.amazonaws.com`.

**4. Copy the trust policy values.** In **Cloud roles**, click **Connect an AWS role** and find the card titled **Set the role's trust policy to accept these values**. Copy the **Issuer**, **Audience**, and **Subject prefix** rows. Two more rows appear there: **Tenant ID for tokens** holds your organization ID, and **StringLike sub** holds the Subject prefix plus `*`, which is the value for the trust policy's `StringLike` condition.

**5. Click Cancel.** Leave the dialog without connecting, because the role is connected only after it has been created in AWS.